An Admin in a Claude Enterprise organization can see the setting for one beta feature yet has no way to switch it, and a custom role that can manage members is in the same position. Changing it takes an Owner, a Primary Owner, or a custom role with Owner access. Until one of them acts, the new version of Claude projects remains off for the organization during its public beta.